**Q: I thought a priority `now` message kills whatever Claude is doing. In my Claude Agent SDK for TypeScript app the shell command kept going, and a web search came back with `detachedToolCall`. What happened?**

The behavior you remember predates version 0.3.286. That release changed a person's priority `now` message so that it moves running shell commands, agents and MCP calls to the background and joins the running turn instead of stopping it.

Version 0.3.287 then changed what web tools report. A WebFetch or WebSearch call that steps aside for a priority `now` message gets this `tool_use_result`:

```ts
{ detachedToolCall: true }
```

The call's actual result follows in a later turn, so your host should expect it there.